"It's the same repo, and `main` is the branch we use," a frontend lead named Olu writes to the help desk after Claude Code rejects his team's plugin marketplace. The company's managed allowlist, `strictKnownMarketplaces`, contains this entry:

```json
{ "source": "github", "repo": "acme-corp/plugins" }
```

The allowlist uses exact matching, and for `github` sources the optional `ref` and `path` fields count. Claude Code therefore regards both of these as sources distinct from the entry above:

```json
{ "source": "github", "repo": "acme-corp/plugins", "ref": "main" }
{ "source": "github", "repo": "acme-corp/plugins", "path": ".claude-plugin/marketplace.json" }
```

Olu's source names `main` explicitly while the approved entry has no `ref`, so they don't match. Either he adds the marketplace with neither field set, or the administrator lists the variant he uses as its own entry in `managed-settings.json`.